**Choosing a Claude API skill subcommand for preserved thinking**

Preserved-thinking models, including Sonnet 5.5 and Claude Haiku 5.5, lose reasoning or fail requests when earlier content is rewritten, and three subcommands of the Claude API skill bear on this. To understand the check and see each edit in append-only form, use `migrate`. To carry that out on a harness already built, scanning, measuring, fixing and measuring again, use `preserved-thinking-migration`. A cost audit can surface the same problem, since a prefix edit that breaks the cache mid-task is also a break finding. That audit belongs to `cost-optimize`, a sibling that does not have to run first.